**Can I paste a repo's `AGENTS.md` into the system prompt?**

*New to building coding agents on the Claude API. Lots of people can edit that file and my user hasn't vetted it.*

Deliver it only in a `tool_result` block. That rule covers an instruction file other people can change, such as `AGENTS.md` or `CLAUDE.md`, and stored memory, whenever your user would not expect Claude to trust the text. It applies from the very first version of the file.

Three places to avoid:

- A system message, since the API's system role carries your own instructions as the developer, and the file would be followed as such.
- The text of a user message.
- The top-level `system` field, in new conversations.

Conversations already running need more care: taking the file out of `system` or the opening message invalidates all earlier thinking.